At a retailer, a full-stack developer inherits a customer login built on Microsoft's consumer identity service and is asked to move it to Descope. The service is Azure AD B2C, also written out as Azure Active Directory B2C. The Descope plugin in the Claude marketplace includes a matching skill, `azure-ad-b2c-to-descope`, which is meant to be used whenever anyone asks about migrating from Azure AD B2C to Descope. Its description covers both the developer doing the migration personally and a technical lead weighing the move. The developer, doing the work himself, is in the first group; his manager, who still has to judge the plan, can put her questions to the same skill.